An engineer on a Mac launches an agent inside a sandbox, and the agent in turn wraps one of its own commands in the same sandboxing tool with stricter settings. She wants to know which set of rules that inner command obeys.

The README of Anthropic Sandbox Runtime (srt) answers this in its description of the top-level `default` option. When srt itself runs inside any srt sandbox, meaning the `SANDBOX_RUNTIME` environment variable is set and macOS refuses a second profile, the command runs under the outer sandbox. Only the outer sandbox's rules apply.

For her setup, the inner settings do not take effect in that case. Any host or path she needs restricted for the inner command has to be restricted in the configuration of the outer srt sandbox that launched the agent.